**Q: Limited budget, dense diagrams. For Claude Opus 5, do I spend on more thinking or on building image tools?**

Build the tools. For vision tasks on Claude Opus 5, tool use is a more cost-effective lever than thinking alone (thinking is the reasoning that the model does apart from its visible response).

Claude Opus 5 shows its strongest vision performance when it has tools that let it analyze an image iteratively, crop it, and visually verify its own work. With a dense diagram, that means the model can crop to a crowded region, examine it, and check its reading before answering. For frontend replication, it means the model can look at its result and verify it visually.